An independent publisher wants his poetry press's site to have character, and he asks whether headings and paragraphs need different fonts.

According to the frontend-design skill (anthropics/claude-plugins-official), they don't. A page can use one type family or two, and if it uses two, they should be clearly distinct. Typography, the skill says, "carries the personality of the page," so Claude is told to choose typefaces deliberately instead of taking the default families it would reach for on any other project.

The skill also asks for a clear type scale, meaning a planned set of text sizes, that follows the default guidance of The Elements of Typographic Style, with intentional weights, widths and spacing. Where type serves as a headline or visual element, the treatment itself should be an active part of the design, not a neutral delivery vehicle for the content.